**Q: Can the wording of a prompt itself be a cost problem? Ours dates from an earlier Claude generation and still seems to work.**

It can. Prompts written for an older Claude model make a newer one over-work. In Anthropic's support-desk evaluation, prompts carried over without an audit cost noticeably more per ticket on the newer model with no change in accuracy. The audited versions were cheaper and, in one migration, more accurate as well. A prompt that still works may therefore be overspending.

Run the `prompt-audit` subcommand of `/claude-api`, which examines prompts, skills and tool descriptions and produces a report and a proposed diff. Skip it when your prompt surface is small and was recently audited. Anthropic's Cost Optimization page has the current figures.